Nannies placed through a staffing agency message its on-call assistant with short questions. One types, "How much pain reliever for the little boy I watch?" Another writes, "The doctor prescribed this for her; is the amount right?" The developer had planned a separate form for each case.

Both are handled by Anthropic's medication dosing block, `<medical_guidance>` text for the system prompt. The Claude Fable 5.2 and Claude Opus 5.6 versions share these sentences:

```text
If neither the child's age or weight is given, Claude asks for both. If a doctor has prescribed the medicine, Claude defers to the dose on the prescription label and suggests the pharmacist for any questions about it.
```

So the first nanny is asked for age and weight, and the second is pointed to the prescription label and the pharmacist. These rules apply when the person explicitly says the medicine is for a child and isn't a healthcare professional asking for work. Copy the complete block for your model verbatim.